**Decision guide: SQL or ready-made metrics in the Allium connector for Claude**

The Allium connector, which brings blockchain data into Claude, offers two routes to a number: a prepared metric or a SQL query. Its marketplace listing presents them as alternatives.

*Check whether the topic has a ready-made metric.* The listing says such metrics exist for stablecoins, DEXes (decentralized exchanges), lending, and RWAs (real-world assets). If a question falls into one of those four areas, a metric can be pulled without running SQL. Two listed tools have catalog metrics in their names: `list_catalog_metrics` and `get_catalog_metric`.

*Otherwise, find the table.* According to the listing, the connector can locate the right table in Allium's schemas and docs. The documentation and schema tools are `search_schemas`, `search_docs`, and `browse_docs`.

*Then run the query.* SQL runs across 135+ chains, by the listing's count. The SQL and results tools are `run_sql_query`, `get_query_run_results`, and `get_terminal_results`.

| Situation | Route | Related tools |
|---|---|---|
| Stablecoin, DEX, lending, or RWA metric | Ready-made metric | `list_catalog_metrics`, `get_catalog_metric` |
| Table not yet known | Schemas and docs | `search_schemas`, `search_docs`, `browse_docs` |
| Table known | SQL | `run_sql_query`, `get_query_run_results`, `get_terminal_results` |

Three further tools in the listing sit outside this table. Skills are handled by `list_skills` and `get_skill`, and `list_compute_profiles` appears as a single tool. The marketplace page gives these tools by name only, so the groupings above follow the names.